**Q: Code sessions in WSL won't start in Claude Desktop. We use gcloud sign-in with Claude Models on Google Cloud (Anthropic managed). Fix?**

Claude Desktop refuses Code sessions in Windows Subsystem for Linux (WSL) when this provider authenticates with gcloud sign-in or a credentials file. Use a helper script instead, meaning an executable on the device that prints a Google access token.

In-app Google sign-in also works for WSL in Claude Desktop 20.10192.0 or later, provided you leave **Google OAuth scopes** empty. Claude Code in the WSL distribution then gets the user's short-lived access token. An earlier version can refuse to start these sessions, so update the devices before relying on that method.